Text is appearing twice in the chat window, and the front-end engineer maintaining her team's fork of the assistant-ui × Claude Managed Agents quickstart (in anthropics/claude-quickstarts) has been searching React components for the cause. The place to look is `lib/managed-agents/reducer.ts`. It is one pure function that maps Managed Agents session events to assistant-ui messages, and it knows nothing about React or fetch.

Because all mapping happens there, questions such as "why did the text duplicate" or "why is the gate not showing" come down to which branch of `applyEvent` handled which event. She should trace the offending event to its branch.

If the fix changes the mapping, the quickstart's setup guide advises changing the test first. The unit test folds the golden turn, a reference turn taken from the wire protocol, and it runs with:

```
npm test
```